**I'm not an Admin in our Claude Console org. Can I set up sign-up from our connector anyway?**

Setting up sign-up with Claude from a connector requires the Admin role in a Claude Console organization, so you need that role or an Admin's involvement. Testing and review add a second condition: a Console Admin must manage the connector's listing on claude.ai with the same Claude account. An Admin on one account and a listing manager on a different account doesn't satisfy that. Work out early which Admin will handle the listing on claude.ai. The feature is part of signing in with Claude, a Beta Service that might not be suitable for production use.